Two deletions belong on the to-do list for any Messages API code headed for Claude Opus 5.6. First, check whether the conversation is sent with an assistant turn already filled in as its last entry. That is prefill, and `messages` (spelled `Messages` in C# and Go) mustn't end that way. Second, search the request for the three sampling parameters, `temperature`, `top_p` and `top_k`, and omit whichever ones appear. If either leftover remains, a request to `claude-opus-5-6` can fail with a 400 error, no matter which model the code used before.